**Initializing the Zoom Video SDK for Windows**

To start the Zoom Video SDK on Windows, an app must supply the domain `L"https://zoom.us"`. It can also turn logging on and choose a prefix for log files. According to the Zoom plugin's API reference in Anthropic's knowledge-work-plugins repository, those values go in the required `domain` field (type `const zchar_t*`), in `enableLog` and in `logFilePrefix`. All three belong to `ZoomVideoSDKInitParams`, the structure that `IZoomVideoSDK`, the SDK's main interface, accepts here:

```cpp
virtual ZoomVideoSDKErrors initialize(ZoomVideoSDKInitParams& params) = 0;
```